**Q: Which Claude Platform features have their own description of how a refusal appears? Doing an audit.**

Four of them: batches, threads, compaction and Managed Agents. A refusal is the response to a request that Claude refused, and code built on any of these features can run into one. How it shows is specified for each feature, so an audit should treat them as four separate items instead of inferring one from another. Go through your codebase, note where it uses batches, threads, compaction or Managed Agents, and compare the refusal handling at each spot with Anthropic's reference page "Refusal responses". That page also describes a refusal's fields and when it arrives.